# Code review: a nightly member sync for a Claude Console organization

**What the job does.** Each night it reads a staff list from another system and calls the Admin API to invite new people to the Claude Console organization, remove those who are missing from the list, and align roles. It authenticates with an API key.

**Comment 1: the credential.** Inviting members counts as a sensitive action. Since January 7, 2027, the default is that API keys are not allowed to perform sensitive actions in a Claude Console organization. Please move this job to an access token.

**Comment 2: why it may still be passing.** The invitations have kept working, and the likely reason is a compatibility setting. For most organizations whose keys had recently performed sensitive actions, Anthropic enabled a setting that lets API keys continue to do so. Ask one of our admins to review it, since the same setting lets API keys manage admins as well.

**Comment 3: removals and role changes.** The job sends a removal for everyone absent from the staff list, with no special handling for admins. Before January 7, 2027, the Admin API rejected attempts to remove an admin or alter an admin's role, so a bad row in the list did nothing to them. The Admin API can now manage admins in most Console organizations, which means those requests can succeed. Before the next run, inspect exactly what the job sends for each admin.

**Comment 4: staying current.** Changes to the Claude Console, the Claude API and the client SDKs appear, newest first, in the Claude Platform release notes. The README links to the Claude Code CHANGELOG.md in `anthropics/claude-code`, which tracks a different product, and Claude Apps notes live in the Claude Help Center.